At the top of the claude-for-manufacturing plugin's Quality Register page sit the rows with escape clocks, the notification deadlines copied from each NCR (nonconformance report). Sorted in with them are rows where parts reached a customer but no window could be computed; these read *window unknown*. The quality register record contract triggers that placement and label when a row's `escape_clock_unknown` field is true.